**Why edits to an attached file can show up in a chat**

Suppose a user attaches a spreadsheet to a Chat conversation in Claude Desktop on third-party (3P), then changes the original while the conversation remains open. The conversation may see the changed content. An attachment isn't always a frozen snapshot: where the filesystem supports it, the app hard-links the file instead of copying it. These hard links, or copies, live in the conversation's `uploads/` folder.